**One "find" action requested, four enabled**

Requesting a single "find" action on Zapier may leave four switched on, since one action can bring a related bundle with it. Omitting the action name goes further and activates the app's entire set, delete, send-email and raw API request among them. What ends up live can therefore exceed what was asked for. Anthropic's small-business plugin records both behaviors in its build-connector skill as a warning that a menu is the wrong mental model for `enable_zapier_action`.